**Q: I expected a bare JSON array from Claude's analytics usage endpoint and my deserializer choked. What's the actual envelope?**

`GET /v1/organizations/analytics/usage`, part of the beta Usage and Cost Analytics API, returns an object with four top-level fields:

- `data`: the rows.
- `has_more`: a boolean.
- `next_page`: a token such as `page_V2mQ4dkt9HcbX3pLr...`.
- `data_refreshed_at`: a timestamp such as `2026-09-18T16:02:11Z`.

Inside `data`, each row has `starting_at`, `ending_at`, `group` and `usage`. Make the fields of `group` nullable in your types, because dimensions you didn't group by come back as `null`. In a query grouped by model, `model` holds a value such as `claude-sonnet-5`, while `workspace_id`, `api_key_id` and `actor` are `null`.